**Pushwoosh ManyMoney: any tools for archiving a journey, cancelling a message or checking a device?**

All three are covered. Pushwoosh ManyMoney, a Claude marketplace plugin that connects an AI client to a Pushwoosh project, lists two archiving tools for journeys, `archive_journey` and `archive_journey_v2`. For cancelling there is `cancel_message`, and for checking there is `check_device`. The plugin also offers a tool named `compile_filter`. Its listing gives these tools by name only and does not explain how the two archive tools differ. It does say that every action in the plugin runs under the user's own Pushwoosh permissions.